**"Code sessions are turned off by your organization"**

This message replaced a retry prompt in third-party (3P) deployments of Claude Desktop on 2026-09-02, appearing when someone requested a Code session that the organization had disabled. In that state, v1.44121.1 refused to start Code sessions even on a direct request, withheld the computer from Remote Control, and stopped Preview from scanning projects for a dev server. The cause of all these effects is the setting `isClaudeCodeForDesktopEnabled` being `false`.